**Q: I've fiddled with the trace options on our Claude telemetry destination and want to start clean. Is there a reset? Also, when I tweak just one option, do the rest get lost?**

There is a reset, and single tweaks are safe. In the Claude API's beta Update a Telemetry Destination endpoint (`POST /v1/organizations/telemetry_destinations/{destination_id}`), the `traces` parameter carries the traces settings to change. Settings you omit from it keep their stored values, so you can send only the one you care about.

To put every traces setting back to its create default, send `traces` as `null`:

```json
{"traces": null}
```

Leaving `traces` out of the body entirely is different: the stored traces settings stay as they are. Inside `traces`, only `endpoint_url`, `content_mode` and `max_content_bytes` accept `null` individually.